# Architecture decision record: where our report-building agent runs

**Status:** accepted.

**Background.** We plan an autonomous agent that assembles weekly engineering reports, built on Claude Managed Agents. Two choices were open: the platform through which we reach the feature, and the environment, meaning the configuration for where sessions run.

**Platforms considered.** Managed Agents is offered in four places, and its status is beta in every one:

- Claude API
- Amazon Bedrock
- Claude Platform on AWS
- Claude Models on Google Cloud (Anthropic managed)

No option avoids beta, so maturity did not separate them. Setup effort did. The Managed Agents quickstart examples are written against the Claude API. Choosing Claude Platform on AWS or Claude Models on Google Cloud (Anthropic managed) would mean following that platform's own setup steps in place of the quickstart's and adapting each example.

**Environments considered.** There are two: a cloud sandbox that Anthropic manages, and a self-hosted sandbox on our own infrastructure.

**Decision.** We use the Claude API, so the examples apply as written, and the Anthropic-managed cloud sandbox, since we have no servers set aside for this job. If we later want sessions executing on our own machines, the environment is the thing to configure as a self-hosted sandbox.

**Consequences.** A session, which is a running instance of an agent, is a stateful resource. Its transcript persists until we delete it, so removing old report transcripts is our job. Managed Agents is not eligible for zero data retention (ZDR). The single exception is self-hosted Managed Agents under Legacy ZDR, which does not describe our cloud sandbox setup.